**How do I switch risk detection off for the whole server?**

*New to self-hosted Claude Managed Agents. I never enabled anything in config, yet the server offers this session-flagging feature. Where's the switch?*

The setting is `risk_detection.serve`, and its environment variable is `CMA_RISK_DETECTION__SERVE`. It decides whether the server offers risk detection, the feature that reviews agent sessions and flags risky ones.

You see it because the default is on whenever the server is able to run it. To stop offering it, set `risk_detection.serve` to `false` in the server's settings file and apply the change. If you deploy with Docker Compose or Kubernetes, use the file, not the variable.

Offering the feature differs from running it: the first check starts when an administrator turns risk detection on.